**Decision Guide: When Built-In Memory for Claude Managed Agents Fits**

Claude Managed Agents offers a built-in memory layer that Anthropic describes as intelligence-optimized and as balancing performance with flexibility. The questions below compare a project against uses that Anthropic and its customers have reported.

**Do the agents run long and improve over time?** Anthropic says memory is optimized against internal benchmarks for long-running agents that get better across sessions and share what they have learned with each other.

**Does the goal match a reported use?** Anthropic named three purposes teams had been pursuing with memory: closing feedback loops, speeding up verification, and replacing custom retrieval infrastructure.

**Is the team building memory infrastructure itself?** Ando, which is building its workplace messaging platform on Managed Agents, uses memory to capture how each organization interacts. In Ando's words, "Memory lets us stop building memory infra and focus on the product itself."

**Do the same problems recur across sessions?** Wisedocs built its document verification pipeline on Managed Agents. Cross-session memory let its agents identify and remember recurring document issues, "including ones we didn't think about," and Wisedocs reported a 30% speedup in verification.

A team that decides to try the feature has two routes for deploying its first agent with memory: Anthropic's CLI or the Claude Console.